**Where Claude accepts images: an overview**

Vision is Claude's ability to read images sent as input. Every Claude model has it, so a developer never has to look for a special image model. A text application built on `claude-opus-5-6`, `claude-sonnet-5-6` or `claude-haiku-5-5` can begin sending pictures while keeping its model ID. The capability is also always on in both the Messages API and Claude Managed Agents.

What varies is the platform through which the model is reached. An image travels in an `image` content block, and the block's source can be base64-encoded data embedded in the request, a URL to a hosted image, or a `file_id` returned by the Files API. Some platforms accept just the first of these.

Three platforms form the broadest group: the Claude API, Claude Platform on AWS, and Claude Models on Google Cloud (Anthropic managed). Each offers vision for all models through the Messages API as well as through Managed Agents.

Microsoft Foundry offers vision for all Claude models by way of the Messages API.

Claude Models on Google Cloud (Google managed) also covers all models through the Messages API, with two conditions attached. Images must arrive as base64 data, and the request size limit is lower than the one on the Claude API. A request with several images that fits on the Claude API can therefore be too large there.